Developers who rely on ad-hoc middleware and want to move to standard Model Context Protocol (MCP) interceptors will need migration guidance. They will also need to know how to author an interceptor, how to configure a chain, and how to deploy in-process, as a sidecar, or as a remote service. Writing specification text on these four topics falls within the documentation scope of the MCP Interceptors Working Group.